**I remember the activity summaries response having a `summaries` field, and my notes say so too. Has that moved?**

Your notes describe the response as it was before Claude API version `2026-10-21`. With that version, the activity summaries response in the Claude Enterprise Analytics API stopped including `summaries`. Its replacement is `data`.

The API version is chosen through the `anthropic-version` request header, so check what your requests send. When the header looks like this, read `data`:

```
anthropic-version: 2026-10-21
```

Code that still looks for `summaries` under this version is looking for a field the response no longer has. While you're revising your notes on the Claude Enterprise Analytics API, the same version also replaced `actor.email` with `actor.email_address` in the per-user usage and cost reports.